**Folder by folder: what Anthropic can do in an EFS bucket**

A customer-held Amazon S3 bucket for Enterprise Frontier Safeguards (EFS) on Claude Platform stores retained data, transcripts and review files side by side. Anthropic reaches it through seven IAM roles. The Terraform setup creates all seven even when some go unused, so a later decision about what the bucket keeps needs no setup update.

| Folder | Role and its rights |
|---|---|
| `slab/`, `media/` | Ingest writes retained data. |
| `slab/`, `media/`, `slab-manifest/` | Read reads and lists. Maintenance reads, writes and soft-deletes, and never removes an object version. |
| `media/` | Media-erasure lists the folder and permanently deletes object versions, and does nothing else. |
| `inventory/` | Maintenance reads the inventory reports. Verify may read the report manifests. |
| `verify/` | Verify writes, reads and deletes test objects. |
| `transcripts/` | Transcripts writes, lists and permanently deletes, but cannot read a transcript. |
| `review-cases/` | Review writes, reads and lists. |
| `review-summaries/`, `review-notices/` | Review writes. |
| `review-responses/` | Review reads and lists, but cannot write, change or delete. |

The verify role also reads the bucket's configuration. Each grant and rule for retained data holds a second time under the `safeguards-data/` prefix.

Deletion through the review role is fenced off by source identity, the label with which Anthropic names a session's job. A session labeled `anthropic-efs-review-removal` is the only one that can delete, and its S3 actions are limited to listing versions and permanently deleting cases, summaries and notices. The review role has no way to read a transcript.